The maintainer of a theater group's ticketing assistant has fixed what broke her last attempt to change credentials on a Claude Enterprise MCP tunnel. On her Docker Compose host, the second tunnel client had failed, so she removed it and put the old connect token back. She is tempted to jump straight to scaling up the client again.

The switch is repeated from its beginning, **Store the new token**. A tunnel client reads its connect token at startup, so a client started now would read the old token she restored. In one shell, from the deployment directory, she:

1. Confirms that her secrets manager holds the old token, then stores the new one in `data/connect-token`.
2. Starts a second tunnel client with `--scale tunnel-client=2`.
3. Runs the check that removes the old client only when the new one logs `relay authenticated`.

The old token stays in the secrets manager until it's revoked.